When Claude pauses partway through a loop of tool calls to reason about a result, that feature has a stated HIPAA status on Claude Platform: it is eligible for HIPAA readiness. One endpoint is named as applicable, `/v1/messages`. This reasoning between tool calls, which lets Claude consider a result before its next call or its answer, goes by the name interleaved thinking.